`headers` and `headersHelper` are optional fields on a `url` marketplace source in Claude Code's `extraKnownMarketplaces` setting. A `url` source is a direct URL to a `marketplace.json` file, and these two fields give it authenticated access. `headers` lists the header values directly. `headersHelper` names a command that prints headers whose values are too short-lived to list in `headers`, and it requires Claude Code v2.1.238 or later.